**One backend for Claude Code metrics, another for logs**

An organization that stores metrics in one system and logs in another can split the Claude Code OpenTelemetry export by signal, with a different protocol for each. Below, logs travel by `grpc` to port 4317 and metrics by `http/protobuf` to port 4318. The split comes from the `OTEL_EXPORTER_OTLP_LOGS_*` and `OTEL_EXPORTER_OTLP_METRICS_*` protocol and endpoint variables, which have no effect on terminal sessions exporting to a collector set in the Enterprise Admin Console.

```bash
export CLAUDE_CODE_ENABLE_TELEMETRY=1
export OTEL_LOGS_EXPORTER=otlp
export OTEL_EXPORTER_OTLP_LOGS_PROTOCOL=grpc
export OTEL_EXPORTER_OTLP_LOGS_ENDPOINT=http://logs.example.com:4317
export OTEL_METRICS_EXPORTER=otlp
export OTEL_EXPORTER_OTLP_METRICS_PROTOCOL=http/protobuf
export OTEL_EXPORTER_OTLP_METRICS_ENDPOINT=http://metrics.example.com:4318/v1/metrics
```